**Is there a way to find out who interrupted my agent and why? I want to log it from TypeScript.**

The `Interrupt` hook does this, provided you run TypeScript Agent SDK v0.3.335 or later. Its callback receives an `InterruptHookInput` that names the origin of the interrupt in `source`, which is `"user"`, `"session"` or `"system"`. The cause is in `reason`, with the values `"stop"`, `"permission_denied"`, `"rewind"` and `"other"`. A third field, `via`, is `"terminal"` or `"client"` when present, but it is optional and your log line should tolerate its absence.

```typescript
function logInterrupt(input: InterruptHookInput) {
  console.log(input.source, input.reason, input.via ?? "via not set");
}
```